To see how many installs a Claude Code plugin has, or whether it carries the **Anthropic verified** mark that some plugins have, search the catalog on the web. The full plugin catalog is searchable in a browser, without starting a Claude Code session. The site that offers this is Claude Marketplace, found at claude.com/marketplace/plugins.